The risk calibration table is what the `cold-start-interview` skill of Anthropic's product-legal plugin (claude-for-legal repository) calls its key output. Claude builds it from the user's past launch reviews. It has four columns: Issue seen, How often, Typical call and Example. The skill's sample table has illustrative rows for new data collection, third-party integration, comparative marketing claims and children's data. One sample row reads:

| Issue seen | How often | Typical call | Example |
|---|---|---|---|
| Comparative marketing claim | 3/10 | Substantiation required | "'Fastest' claim blocked until benchmarks" |